**Table plus fenced sections: the default layout for Claude eval inputs**

The default layout for reviewing a Claude app eval's inputs is a markdown file in two parts. First comes a table with `id`, `tags`, `expected` and the path of any attached file. One section per case follows, holding the input text in a fenced block. Each fence must be longer than any run of backticks in that case's text, so that a line of backticks inside the case cannot close it.

`````markdown
| id | tags | expected | attached file |
|---|---|---|---|
| c1 | coding | fixes the typo | |

## c1
````
Why does this fail?
```
pritn("hi")
```
````
`````